`https` is a MUST for webhook callback URLs in SEP-3415, the Model Context Protocol (MCP) Events Extension (created 2026-10-05, status Final). A callback URL is the address that a client registers with `events/subscribe` and to which the server POSTs signed events. The proposal's reason is that both the event payloads and the `delivery.secret` in the subscribe request would otherwise transit in cleartext.